**Which model and token limit does the Cookbook's Deepgram interview-question example use?**

The model is `claude-opus-5-5` and `max_tokens` is `1000`. In that Claude Cookbook notebook, published April 10, 2024, one call to `client.messages.create` in the Anthropic Python SDK produces the questions from a Deepgram transcript. It takes four arguments:

```python
import anthropic

client = anthropic.Anthropic()
formatted_messages = [{"role": "user", "content": message_text}]

response = client.messages.create(
    model="claude-opus-5-5",
    max_tokens=1000,
    system="...",
    messages=formatted_messages,
)
```

The `system` string, abbreviated above, carries the instructions for writing open-ended interview questions. The `messages` argument receives a list with a single user message whose content, `message_text`, is the transcript that Deepgram produced from the audio file.